An online bookshop's inventory agent reaches its warehouse MCP server using a key stored in a vault. One day a tool fails, and its error message quotes the key it received. The developer expected the value to be masked, yet the full key shows in the tool result.

This is how self-hosted Claude Managed Agents behaves. A secret stored in a vault isn't removed from a tool result, even when the MCP server does nothing more than echo it.

The masking the developer had in mind applies to something else: the agent identity token, a short-lived JWT the server signs to name an agent. A simple echo of that token becomes `[agent token removed]`. Vault secrets get no such treatment, including when an entry uses `agent_token_header` to send both a token and a vault credential. The fix lies in the warehouse MCP server, whose results and errors should stop repeating the key.